Claude surveys (beta, Enterprise plans) include four default questions. The first, a text question, asks for the most valuable thing the user has recently done with Claude and how they could tell the outcome was better than it would have been without it. The second is multi-select and asks what, if anything, Claude changed about the time that work took. The third asks in text for one way of using Claude that a teammate should copy. The fourth, also text, asks what would break or slow down first if the team lost access to Claude. Admins can add or remove questions before launch.